**Q: I've started talking to Claude on my phone instead of typing, which is great on walks. But what gets collected when I do that? And does Claude know where I am?**

The feature you're describing is dictation, which the Claude mobile apps offer. Anthropic addresses the data side of it in the Anthropic Privacy Center at privacy.claude.com, inside the Consumers collection for Claude Free, Pro and Max plans. The article to open is "What personal data is collected when using dictation on the Claude mobile apps?". Your second question has its own article in that collection, titled "Does Claude use my location?", so read both to cover dictation and location.